Shoppers at an in-store kiosk ask a Claude-powered assistant to compare products, and they walk away if it takes too long. The developer wants a ceiling measured in seconds.

A Claude API task has two limits for seconds. The stop is a task timeout, enforced by the application code and invisible to the model. The signal is the elapsed time shown to the model, which it can pace itself to but which nothing enforces.

The elapsed time, shown against any limit, is appended after the newest user message and never written by editing earlier content, so the cached prefix still matches. The preferred form is a new message, a mid-conversation system message where the model accepts one. Otherwise it goes at the end of the newest user message, with each earlier clock left as sent. The timeout remains in code for calls that stall.